**I'm writing help-center steps for customers who want to adjust what our app can spend. What exactly do they click?**

For Linked billing (beta on Claude Platform), everything is on the Linked platforms page of the customer's Claude Console, and it takes a member with the Admin or Billing role.

- **Add or change your app's cap:** click your app, then **Set spend cap** or **Edit spend cap**.
- **Remove that cap:** click your app, then **Edit spend cap**, then **Remove cap**. The default cap then applies if there is one. Otherwise the app has no cap.
- **Set the default cap**, which covers linked apps without their own: under **Default spend cap**, click **Set default** or **Edit**.